**Spotting a request written for the deprecated MCP connector version**

A `tool_configuration` block nested inside an `mcp_servers` entry identifies older code for Claude's beta MCP connector (Model Context Protocol servers called from the Messages API):

```json
{
  "mcp_servers": [
    {
      "type": "url",
      "url": "https://mcp.example.com/sse",
      "name": "example-mcp",
      "authorization_token": "YOUR_TOKEN",
      "tool_configuration": {
        "enabled": true,
        "allowed_tools": ["tool1", "tool2"]
      }
    }
  ]
}
```

Updating it means relocating those tool settings into MCPToolset objects in the request's `tools` array and switching the beta header to `mcp-client-2025-11-20`. The shape above belongs to the deprecated header `mcp-client-2025-04-04`.